**Claude apps gateway callback fails after a successful IdP sign-in**

A developer finishes signing in at the identity provider (IdP), returns to Claude apps gateway, and the callback breaks: Safari says "this sign-in link has expired", and Chrome reports a Content Security Policy (CSP) error. These symptoms mean the code arrived through `response_mode=form_post`, which sends it to `/oauth/callback` in an automatic POST from another origin. Resolve it on the IdP side by making sure the provider respects the mode the gateway asks for, `response_mode=query`.